**Q: I thought Claude's prompt caching was only for plain text in system prompts. I send a returns policy and a warranty as documents in the user message. Am I out of luck?**

No, the Claude API caches document blocks too. Add `cache_control` to the last document and place the question after it. In Python:

```python
content = [
    {"type": "document",
     "source": {"type": "text", "media_type": "text/plain",
                "data": POLICY}},
    {"type": "document",
     "source": {"type": "text", "media_type": "text/plain",
                "data": WARRANTY},
     "cache_control": {"type": "ephemeral"}},
    {"type": "text", "text": "Can I return opened headphones?"},
]
messages = [{"role": "user", "content": content}]
```

That single marker on `WARRANTY` caches both documents, because caching runs from the start of the request through the marked block.